**Q: I'm new to Claude Platform OAuth. I have a fresh access token, yet checking whether a customer is linked returns 401. How can a valid token be unauthorized?**

A token can be valid and still lack the scope these calls need. In Linked billing (beta), the status check (`GET /v1/user_profiles/{id}`) and the unlink endpoint (`POST /v1/user_profiles/{id}/unlink`) share the same `401` rules. You get that status if no credential was sent, if the credential is invalid, or if the federation rule behind it doesn't grant `workspace:developer`.

Both calls use your app's operator service account, with an access token from Workload Identity Federation. The token has to come from a federation rule that has the `workspace:developer` scope, which is the default. Confirm that the token reaches the API, then check the scope on the rule that issued it.